**Most of my late results leave the prompt cache alone, but a few don't. What's the pattern?**

**Answer:** In Claude's async tools, a late result is the extra `tool_result` that you send for a call you first answered with `status: "running"`. It goes at the end of `messages`, so cached content usually stays unchanged. Check your misses against two cases:

- **The response before it was empty or you left it out of `messages`.** The new result then goes into the `user` message that you already sent, and the cache can be invalidated from the previous result on.
- **The response right before it ended at a `compaction` block.** The cache can be invalidated from that call's latest result before the block on.